**Q: Some of our staff are keen to make their own skills and add plugins, and my manager wants to know what IT can control. What does Claude Desktop on 3P give us?**

You have five managed-configuration keys, all in the Capabilities category of Claude Desktop on 3P (third-party):

- `disableBundledSkills`: Disable bundled skills and workflows
- `skillCreationEnabled`: Allow user-created skills
- `skillScanningEnabled`: Skill and plugin security scanning
- `userPluginMarketplacesEnabled`: Allow user-added plugin marketplaces
- `userPluginUploadsEnabled`: Allow user-added plugins

User-added marketplaces and user-added plugins have separate keys, as do bundled and user-created skills. Each of the five also works with the Admin Console. Unless a label on a key's entry says otherwise, an MDM profile, the local configuration file or a bootstrap server can supply it as well.